# Comparing Four Skills in the Daloopa Plugin for Claude

Four skills in the Daloopa plugin for Claude approach companies from different angles: `comps`, `comp-sheet`, `dcf` and `bull-bear`. The table sets out what the plugin's listing says about each.

| Skill | Kind of analysis | Named elements |
|---|---|---|
| `comps` | Trading comparables analysis | Peer multiples, implied valuation |
| `comp-sheet` | Industry comp sheet Excel model | Deep operational KPIs |
| `dcf` | Discounted cash flow valuation | Sensitivity analysis |
| `bull-bear` | Scenario framework for a given company | Bull, bear and base cases |

**`comps` versus `comp-sheet`.** The names are close, and both refer to comparables, but the descriptions diverge. Trading comparables analysis looks at how similar listed companies are priced, and `comps` uses peer multiples (ratios of value to a financial measure) along with an implied valuation. By contrast, `comp-sheet` builds an Excel model for an industry with deep operational key performance indicators (KPIs).

**`comps` versus `dcf`.** Valuation is named in both descriptions. In `comps` it is implied from peers. In `dcf` it comes from discounted cash flow, the method of converting expected future cash flows into a present value.

**`dcf` versus `bull-bear`.** Each deals with uncertainty in its own way. The `dcf` skill includes sensitivity analysis, which shows how a result moves as assumptions change. The `bull-bear` skill frames a given company in three cases: bull (optimistic), bear (pessimistic) and base (central).